# How to Turn On Cyber Verification Program Access for an AWS Account or Google Cloud Project

The Cyber Verification Program is an Anthropic program that gives approved organizations more access to Claude. It has access levels that are switched on separately for each linked AWS account or Google Cloud project, meaning one that your organization has proved it administers.

1. **Check the platform.** Look up the Claude Help Center's list of platforms that offer the Cyber Verification Program. Linking an account won't bring the program to a platform that lacks it.
2. **Get approved.** Organizations request Anthropic's programs in the Verification Portal. Each program needs its own approval, and linking an account does not supply one.
3. **Link the account.** Enter its ID in the Verification Portal and have an admin of the account run the short setup in your cloud. The portal checks the result, and a successful link shows as Linked. Choose accounts deliberately, since programs you are already approved for can apply once the link exists.
4. **Check whether Enterprise Frontier Safeguards (EFS) is involved.** With EFS, some platforms need different steps, so read "Use the Cyber Verification Program with Enterprise Frontier Safeguards" before going further.
5. **Turn on the access levels.** After approval, open the program's page in the portal and find **Access on linked accounts**. The portal can ask for billing details first.
6. **Allow time.** A change can take some time to reach the account.

For what each platform requires, see "What to do after you're approved" in the Claude Help Center's article on the Cyber Verification Program.